**I figured the `claude_code` preset is simply the "best" prompt in the Claude Agent SDK, so I planned to use it for my research agent. Any downside?**

Yes. The `claude_code` preset is the system prompt of the Claude Code CLI, and most of that prompt is coding guidance. In a research, content or operations agent, the coding guidance competes with the instructions the agent actually needs. The preset is written for coding work, not as a general upgrade.

For non-coding tasks, write a custom prompt string and pass it as `systemPrompt` (TypeScript) or `system_prompt` (Python). Keep in mind that the Claude Agent SDK then sends only what you provide, so the tool guidance and safety instructions your research agent still requires must be part of your prompt.